An engineer working on networking code in the Anthropic SDK for Go wants to treat Go's shared default HTTP transport as a particular concrete type. On his machine the conversion always succeeds, so he sees no reason to handle the other case.

The review rules in the `REVIEW.md` of anthropics/anthropic-sdk-go say otherwise. A single-value type assertion `x.(T)` on an interface value whose concrete type the SDK doesn't control is reported as Important. The rules give `http.DefaultTransport` as the example, because callers can replace it, so the SDK cannot count on its type. The `, ok` form is required instead:

```go
v, ok := x.(T)
```

With this form his code gets `ok` back and can branch on whether the value really had the type he expected.